**How to change the research analyst's behavior in the Chat SDK × Claude Managed Agents quickstart**

The quickstart in `managed-agents/chat-sdk` of the anthropics/claude-quickstarts repository puts a research analyst in a browser chat window. Vercel's Chat SDK provides the chat surface. Claude Managed Agents, which are agents that Anthropic runs server-side, do the research. Three files under `setup/` control what the analyst is.

1. **Provision the agent once.** `setup/create-agent.ts` handles one-time provisioning: it creates the analyst agent and its environment, the sandbox the agent works in. `npm run setup` performs this step and prints two IDs, which go into `.env` as `CLAUDE_AGENT_ID` and `CLAUDE_ENVIRONMENT_ID`.

2. **Edit the configuration.** Open `setup/agent-config.ts`. The model and the system prompt are defined there, and together they are the agent's entire behavior.

3. **Publish the edit.** `setup/update-agent.ts` pushes the edited config onto the agent that already exists, as a new version.

```bash
npm run setup          # first time only
# edit setup/agent-config.ts
npm run update-agent   # after each edit
```

Do not re-run `npm run setup` to apply an edit, because that would create a duplicate agent. The optional `QUICKSTART_MODEL` variable in `.env` overrides the agent's model, and both commands apply it.

If a step goes wrong, read `skill.md` in the same directory, which holds the setup walkthrough, the gotchas and the debugging notes. Claude reads that file and drives the whole setup when started this way:

```bash
cd managed-agents/chat-sdk
claude "walk me through setting up the Chat SDK and Claude Managed Agents"
```